The Open Targets connector, which links Claude to the Open Targets Platform, is set up for an organization by an Organization Owner on the Claude Team or Enterprise plan. The steps are:

1. Navigate to Admin settings > Connectors.
2. Click "Browse connectors".
3. Click "Open Targets".
4. Click "Add to your team".